**Pre-merge checklist for a workflow that reaches the Claude API through WIF**

Run through these items before merging a GitHub Actions workflow that authenticates with Workload Identity Federation (WIF), the mechanism that exchanges GitHub's OIDC token for an Anthropic access token under a federation rule.

**1. The job environment names the rule, organization, service account and token file.**

```yaml
env:
  ANTHROPIC_FEDERATION_RULE_ID: fdrl_...
  ANTHROPIC_ORGANIZATION_ID: 00000000-0000-0000-0000-000000000000
  ANTHROPIC_SERVICE_ACCOUNT_ID: svac_...
  ANTHROPIC_WORKSPACE_ID: wrkspc_...
  ANTHROPIC_IDENTITY_TOKEN_FILE: /tmp/gha-jwt
```

Confirm the prefixes (`fdrl_`, `svac_`, `wrkspc_`) and that the organization ID is a UUID. If the rule covers more than one workspace, `ANTHROPIC_WORKSPACE_ID` must be present.

**2. The workflow may request a token.** Look for `id-token: write`, alongside `contents: read`, under `permissions`.

**3. The token is on disk before the script runs.** This step has to come ahead of the one that calls Claude:

```yaml
- name: Fetch GitHub OIDC token
  run: |
    curl -sS -H "Authorization: Bearer $ACTIONS_ID_TOKEN_REQUEST_TOKEN" \
      "$ACTIONS_ID_TOKEN_REQUEST_URL&audience=https://api.anthropic.com" \
      | jq -r .value > "$ANTHROPIC_IDENTITY_TOKEN_FILE"
```

**4. The rule is tied to a protected branch.** Placing `"ref": "refs/heads/main"`, or your release branch, under the rule's `match.claims` keeps pull-request runs and feature branches from matching.

**5. The trigger produces the `sub` that the rule expects.** The `sub` claim encodes the repository and trigger, and its last segment differs by event: `ref:...`, `environment:...` or `pull_request`. A mismatch here is the most frequent reason on the GitHub Actions side for a failed exchange. The authentication history in the Claude Console records such a failure with the reason `match_subject_prefix`.